**Our ERP is the master list for department codes. Someone currently copies them into claude.ai by hand. Is automating this a sensible use of Claude Enterprise project tags?**

It's one of the cases the feature is meant for. Project tags, in beta, label claude.ai projects with a category and a code, and the Admin API lets your own systems set them. That suits an organization whose codes live in another system that claude.ai should match, and one with more projects than anybody can tag manually. Once the labels are in place, you can charge Claude spend back to a cost center, a client-matter number or another code. You can also get a single total for a group of projects by giving them the same value.